Two retries may not outlast a short overload, and an agent loop that gives up then would exit with a test run or build still in progress. That matters for async tools on the Claude Messages API, where slow custom tools keep working between requests after an initial `running` result. Anthropic's example Python loop answers this by having its client retry a failed request up to 10 times instead of the SDK's default 2. The protection has limits: an error that the SDK doesn't retry still ends the loop.